**Worked example: finishing a Claude Managed Agents run in Python**

A coordinator agent has produced a 7th-grade water cycle unit with help from a standards researcher agent. The calls below use `BETAS = ["managed-agents-2026-04-01"]`.

*Checking the live text.* During the run, the client previewed messages through `event_deltas` and compared each preview with its buffered `agent.message` using `final.startswith(preview)`. A preview shorter than the final text is normal: deltas may be shed under load, and their concatenation is guaranteed only to be a prefix. The buffered text simply replaces it.

*Recovering the document.* The coordinator's prompt required whole-file `write` calls, so the last matching call in the event log holds the final plan.

```python
unit_plan = ""
for ev in client.beta.sessions.events.list(session.id, limit=1000, betas=BETAS):
    if (ev.type == "agent.tool_use" and ev.name == "write"
            and ev.input.get("file_path", "").endswith("unit_plan.md")):
        unit_plan = ev.input["content"]
```

For an agent that patches files with `edit`, skip this replay and read the file itself.

*Applying feedback.* Reviewers want a standards code beside each alignment claim. Only this script modifies the researcher, so it leaves out the optional `version` key. The change applies unconditionally, with no prior read, and the server increments the version.

```python
client.beta.agents.update(
    standards_researcher.id,
    system=RESEARCHER_SYSTEM + "\nCite the performance expectation code.",
    betas=BETAS,
)
```

Existing coordinators keep the researcher version pinned in their roster until they are updated too.

*Cleaning up.* Wait for the session to be idle, then archive the session and its environment.

```python
import time

while client.beta.sessions.retrieve(session.id, betas=BETAS).status != "idle":
    time.sleep(1)  # add a deadline in real code
client.beta.sessions.archive(session.id, betas=BETAS)
client.beta.environments.archive(env.id, betas=BETAS)
```